The no-PHI record is Anthropic's record of a company's confirmation that an organization doesn't process protected health information (PHI). It relates to Enterprise Frontier Safeguards (EFS, in beta) on Claude Platform. With the record in place, PHI stays out of the whole organization, and the organization can't turn on HIPAA readiness. A separate workspace isn't enough, so workloads with PHI run in an organization that doesn't get EFS.